**Q: I've always taken a "turn" to mean that I send a message and Claude answers. Does my code have to send something back after each turn in the Agent SDK?**

No. In the Claude Agent SDK, for both TypeScript and Python, a turn is one pass through the agent loop. Claude produces output, and if that output includes tool calls, the SDK executes them and the results feed back to Claude automatically. All of this happens without yielding control back to your application's code. One prompt from you can therefore produce many turns. They continue until Claude produces output with no tool calls, and at that point the loop ends and the final result is delivered.